A release engineer at a game studio is setting up a new build pipeline. He needs an account for it in the studio's Claude organization, and he first wants to see which such accounts exist so that he does not make a duplicate.

The Claude API beta reference puts both operations on the same path. List Service Accounts uses `GET`, and Create Service Account uses `POST`:

```
GET  /v1/organizations/service_accounts
POST /v1/organizations/service_accounts
```

Neither call accepts an Admin API key. Both need an OAuth access token with the `org:admin` scope, which comes from `ant auth login --scope org:admin` or from a workload identity federation rule. The engineer logs in with that scope, sends the `GET` to review the existing service accounts, and sends the `POST` if none of them fits the pipeline.